Nobody on a theme park's engineering team recognizes one of the trusted certificates listed for the link between Claude and the ride-scheduling server. The developer's instinct is to have it removed at once and move on.

A Claude Enterprise MCP tunnel has a defined path for a certificate authority (CA) under **Certificates** that no one can account for. Work with an Owner and follow the "Revoke an unused certificate" procedure. Its first check rules out an innocent explanation: an old CA that one of your installs still serves.

What follows depends on that check. If the CA is still unexplained afterward, also respond as you would to a compromised MCP tunnel. That holds even if the Owner has already revoked the CA. An attacker with both a connect token and a setup token can add a CA and read requests, including OAuth tokens.